**Claude Opus 5 at `low` effort**

Even with effort turned down to `low`, Claude Opus 5 outscored Claude Opus 4.8 running at its default on Anthropic's 478-problem SWE-bench Pro subset. It did so for about 30% of Opus 4.8's cost per solved task, priced as a Claude Platform customer is billed. Effort is the per-request setting that exchanges cost for intelligence. Each side of the comparison is one run from August 2026, and the result describes this coding benchmark subset, whose scores are not comparable to the public leaderboard.